**A conversation before the sprint: summarizing PDF reports in bulk**

Two engineers, Ines and Tom, were scoping a nightly job that would send a backlog of PDF market reports to Claude for summaries.

Tom asked whether they had to build a converter first. Ines said that Claude Platform supports PDF input, and that the handling capabilities and limits are laid out at `https://platform.claude.com/docs/en/build-with-claude/pdf-support.md`. She suggested comparing their biggest reports with those limits before deciding on any preprocessing.

He then proposed looping over the reports and sending one message at a time. She pointed to batch processing instead. On the Claude API it is a distinct feature with dedicated endpoints and a request format of its own, so the existing single-message code could not be reused without changes. Tom wondered how the job would learn that the work had finished. The client polls, Ines answered: the job submits the batch and keeps checking until it can collect the results.

The last topic was hosting. Their company was considering Claude Platform on AWS, and Tom assumed that the IAM policy (the AWS permission document) attached to their chat service would cover the new job. Ines disagreed with assuming it. On that platform each API capability requires its own specific IAM actions, so a policy written for one set of capabilities has to be checked against another. They agreed to list every capability the job would call and look each one up at `https://platform.claude.com/docs/en/api/claude-platform-on-aws-iam-actions.md`, which gives the action names, the resource ARNs and example policies.